**Q: My agent should run on a schedule. What does launch-your-agent do about that in its last step?**

The final step of Anthropic's launch-your-agent skill for Claude Code is called "make it theirs". If your agent is scheduled, Claude creates the Claude Managed Agents deployment, using only relative dates in `initial_events`, and follows it with a manual `run` test. In the same step, eval results are recorded per agent version and the Next directions, the plan for later versions, are finalized. That plan includes the instruction "re-run evals before promoting any new agent version to the deployment". The skill then invokes `/wrap-up`.